Preserved thinking is the Claude Platform topic that explains why editing earlier turns of a conversation can return a 400 error when thinking blocks are sent back in the request. Thinking blocks are the parts of a response that carry the model's thinking. The topic matters for Claude Sonnet 5.6 (`claude-sonnet-5-6`), where adaptive thinking is always on. Anthropic's page on it is at https://platform.claude.com/docs/en/build-with-claude/preserved-thinking.